**Which Claude model should I pick for moderating user posts? Do I need the biggest one?**

*I assumed content moderation needs the most powerful model available, but our budget is limited.*

Not necessarily. Start with how much content you have to process, because data volume is an important factor in choosing a Claude model for moderation. When cost matters, a smaller model such as Claude Haiku 5.5 is an excellent choice because it is cost-effective. The gap shows at scale: for a social platform with 1 billion posts per month, Anthropic estimates $3,610 USD a month on Claude Haiku 5.5, against $180,500 USD on Claude Opus 5. Your actual costs might differ from those estimates, so work out your own volume before deciding.